**The `<plugin>--v<version>` tag convention in Claude Code**

`<plugin>--v<version>` is the git-tag format that Claude Code uses to resolve the version ranges in plugin dependencies. The tag consists of the plugin's name, two hyphens, the letter `v`, and the version. For a plugin named `code-formatter`, release tags take this form:

```
code-formatter--v<version>
```

Authors who publish a plugin through a marketplace should tag their releases this way, so that other plugins that declare a dependency on theirs can resolve a version.